**Q: I only know our Linear team as "ENG". Do I have to find its UUID before I can fetch it over GraphQL?**

No, not for the lookup. The linear-api skill reference in Anthropic's claude-tag-plugins repository says that the Linear GraphQL API's `team(id)` field accepts either a UUID or the team's key, so this query works:

```graphql
{ team(id: "ENG") { id key name } }
```

If you don't know the key either, `teams(filter, first)` lists teams. To manage teams, use the mutations `teamCreate(input)`, `teamUpdate(id, input)` and `teamDelete(id)`. The key is only a convenience for reading: mutations always want UUIDs, and `teamId` inputs do not accept a key like "ENG". Fetch the `id` first, as the query above does.